**Worked example: building a project tracker with Claude and Caffeine**

Suppose the owner of a small business wants an app that tracks projects. She uses the Caffeine connector from the Claude marketplace, which links Claude to Caffeine, an AI app builder.

1. *One message.* She describes the tracker in plain language. Caffeine is presented as a no-code way to create custom software on demand, for a person or their AI agent, and a single message can create an app. Claude creates it from her prompt.

2. *Watching the build.* With the connector, Claude can follow live build sessions and preview each draft. The connector's chat and session tools share the `caffeine_chat_` prefix. They include `caffeine_chat_start_session`, `caffeine_chat_watch_session`, `caffeine_chat_session_status`, `caffeine_chat_session_transcript`, `caffeine_chat_tail`, `caffeine_chat_detach_session` and `caffeine_chat_resume_session`.

3. *Refining.* After seeing a draft, she asks for changes just by chatting, and Claude refines the app by conversation. The same prefix covers `caffeine_chat_send`, `caffeine_chat_reply` and `caffeine_chat_submit_form`. Caffeine's listing claims that every upgrade is checked so that a change can't silently lose her data, part of what it calls tamperproof serverless software with safe upgrades and no vendor lock-in.

4. *Asking the data.* Once the tracker holds real records, Caffeine says that the data serves as a living model of the business. She can ask "which project is most profitable?" in plain language and receive an answer instead of building a dashboard.

5. *Later apps.* If she builds more, Claude can manage every project in one place through the connector.